Dictation on the Claude mobile apps

Dictation is a feature of the Claude mobile apps that lets a user speak a prompt to Claude instead of typing it. A prompt is the message or request that the user sends to Claude. With dictation, the user says that message aloud, and the app converts the spoken words to text before they are used to prompt Claude.